**Q: New to the Claude Agent SDK here. All my sessions seem to work in the same folder. How do I give each one its own?**

That is the default: every session's `claude` CLI subprocess inherits your application's working directory. Pass a different `cwd` value in the options of each session's `query()` call.

TypeScript, iterated with `for await` (top-level `await` requires a `.mts` file or `"type": "module"` in `package.json`):

```typescript
import { query } from "@anthropic-ai/claude-agent-sdk";

for await (const message of query({
  prompt: "Summarize the files in this directory",
  options: { cwd: "/work/session-a" },
})) {
  console.log(message);
}
```

Python, iterated with `async for`:

```python
import asyncio

from claude_agent_sdk import ClaudeAgentOptions, query


async def main():
    async for message in query(
        prompt="Summarize the files in this directory",
        options=ClaudeAgentOptions(cwd="/work/session-a"),
    ):
        print(message)


asyncio.run(main())
```

A second session would use another path in place of `/work/session-a`.